**We already have a homegrown summarizer. Can we keep it?**

*Our team wrote a summarizer for our Claude API chats a while ago. Does it need any special header now that server-side compaction exists, and is it still a sensible choice?*

Your own summarizer runs in your code, so it needs no beta header and no parameter. The work stays with you: the summarization call, its prompt, and the history rewrite. You then send the summary back as a message of your own.

Keeping it fits when you already run it and it replaces the whole history with the summary. If it keeps some turns, note that on models with preserved thinking the thinking in those turns fails the prefix check. The alternative is the Claude API's beta compaction, where Claude writes the summary on the server.